"Will anything actually run my code on the new system, or will it only be rewritten?" An energy analyst asks this on hearing that her Databricks notebooks are headed for Oracle AI Data Platform (AIDP). Her notebooks are built from many cells, and a rewrite that nobody has executed would not reassure her.

Oracle describes its plugin, the Oracle AI Data Platform Workbench Databricks Migrator, as migrating in two passes. Pass 1 rewrites dependencies. Pass 2 works cell by cell on a live AIDP cluster with Claude, and its steps are to execute, verify and fix. The answer to her question lies in the second pass: the cells are run on the destination platform, checked there and corrected, after the dependency rewrite is done in the first pass.